A seed catalog company has an admin panel that lists its bulk Claude jobs for writing planting guides, and the staff want a "Remove" button beside each row. The developer has to decide what that button does for jobs in different states.

Those jobs are message batches in the Message Batches API, which processes many Messages requests asynchronously. Removal is a single call:

```
DELETE /v1/messages/batches/{batch_id}
```

For a batch whose processing is over, the button can send this request whenever someone clicks it. A batch that is still in progress needs an extra step: cancel it first, then delete it. Cancellation might not take immediate effect, so the panel should poll the batch status and send the delete request only after processing has ended.